**Can I actually read the system prompt Claude Fable 5.1 gets on claude.ai, or is that kept secret?**

It is public. Anthropic publishes the system prompt (the standing instructions given to a model ahead of the conversation) that Claude Fable 5.1 uses on claude.ai and in the Claude apps. You can read it in the Claude Platform release notes, under system prompts:

https://platform.claude.com/docs/en/release-notes/system-prompts/claude-fable-5-1

Note the scope of that page: it is the prompt used on claude.ai and the Claude apps. The address ends in `claude-fable-5-1`, the same string as the model's ID on the Claude API, so check that suffix to confirm you are looking at the Fable 5.1 prompt.